# Comparing `/commit` and `/commit-push-pr`

Two slash commands in Anthropic's Commit Commands Plugin for Claude Code create git commits. They differ in how far they go and in what text Claude writes.

| | `/commit` | `/commit-push-pr` |
|---|---|---|
| End result | A git commit | A commit, a pushed branch and a pull request (PR) |
| What Claude examines | Git status, staged and unstaged changes, recent commit messages | All commits in the branch, not just the latest |
| What Claude writes | A commit message in the repository's style | A commit message and a PR description |
| Where the Claude Code attribution is documented | In the commit message | In the PR description |

`/commit` works in six steps: it analyzes git status, reviews staged and unstaged changes, reads recent commit messages to pick up the repository's style, drafts a message, stages the relevant files and creates the commit. The plugin's README says that the command follows conventional commit practices and avoids committing files that hold secrets, naming `.env` and `credentials.json`.

`/commit-push-pr` covers the whole path to a pull request in one step. If the current branch is main, it first creates a new branch. It then stages and commits the changes with an appropriate message, pushes the branch to origin, and opens the pull request with `gh pr create`, a command of the GitHub CLI. Its last action is to provide the PR URL.

The description that `/commit-push-pr` writes has three parts: a summary of changes in 1-3 bullet points, a test plan checklist and the Claude Code attribution. Claude analyzes the full history of the branch to produce it.